**Q: I looked at my Claude monthly recap on my laptop and then on my phone, and they matched word for word. I figured it was written fresh every time I opened it. How do I get a new version?**

The match is expected. Claude saves your monthly recap, the overview of how you have been using Claude, so you normally see the same recap for a given period on all your devices. To have it rebuilt, click the refresh icon next to the range dropdown, which is the control at the top that starts out as "Past month." That regenerates the recap for whichever range is currently selected. Recaps are available on Free, Pro, Max, and Ultra plans with memory turned on, and not on Team or Enterprise plans.